**Why an advisor thread has no agent snapshot**

A platform advisor in the Claude Managed Agents beta is never created as a separate agent. You declare it with one roster entry in `multiagent.agents`, naming a more capable model for the working model to consult. Since an Agent resource does not exist for it, the thread of a consultation has nothing to snapshot, and code that expects the usual snapshotted agent finds something else. The platform puts the roster entry itself, `{"type": "advisor", "model": ...}`, into the thread's `agent` field.